# Worked example: wrapping up a Claude Code terminal session

Priya has spent an afternoon refactoring a payments module with Claude Code in her terminal. Before stopping, she wants to inspect the work, save the discussion, and decide how to continue.

She begins with the changes:

```
/diff
```

`/diff` lets her review what changed in her working tree, and that includes the edits Claude has made so far.

Next she saves the conversation as plain text:

```
/export refactor-log.txt
```

Passing a filename normally writes directly to that file. Priya exported to the same name yesterday, though, and on v2.1.327 or later Claude Code refuses a file that already exists. She runs `/export refactor-log-2.txt`, which succeeds. Running `/export` alone would have opened a dialog offering to copy to the clipboard or save to a file.

Now she has two ways to go on. To keep working in the Claude Code Desktop app, she can run `/desktop` or its alias `/app`, which continues the current session there. That command has requirements for supported platforms, sign-ins, and minimum versions, so it depends on her setup meeting them.

To stop for the day, she can run `/exit` (alias `/quit`), which exits the CLI. The outcome would differ if she were attached to a background session. In that case `/exit` detaches her, and the session keeps running.